Dana runs a language-tutoring app built on Claude Managed Agents. Every lesson begins with the tutor having forgotten that a student always confuses past tenses, so she pastes old notes into each new conversation by hand. She wonders whether switching to one particular model would give her a finished, generally available way to carry notes forward.

The feature that fits is memory stores. A Managed Agents session starts with a fresh context by default, and a memory store lets the agent carry preferences, prior mistakes and domain context across sessions. Changing models won't change the release stage, though: memory stores are in beta on every supported model, whether she picks `claude-opus-5-6`, `claude-sonnet-5-6` or `claude-haiku-5-5`. On the Claude API, her memory store requests need the beta header `agent-memory-2026-07-22`.